On a hospital scheduling team, a build engineer had pinned the `Anthropic` package to an older version months earlier so that nothing would shift under the application. Now a colleague's pull request raised a second package, Anthropic.Mcp, to 1.0.0 and left the pin untouched. The engineer wanted to know whether the two could stay out of step.

They could not. Anthropic.Mcp is part of the Anthropic C# SDK, and with version 1.0.0, released on 2026-10-21, it began to require the `Anthropic` package at version 13.0.0 or later. The release marked this new minimum as a breaking change.

Since the pinned version was below 13.0.0, it did not meet the requirement. The engineer asked for the pull request to raise `Anthropic` to 13.0.0 or a later version in the same change that brought in Anthropic.Mcp 1.0.0.